A developer building a database-migration assistant appends every Claude response to the history the moment it arrives. When an error strikes during a long pause for a migration, the saved history ends with a tool request that nobody answered.

The migration runs as an async tool call on the Claude Messages API, and the pause is a held wait call: Claude called the `wait` tool, and the application left it unanswered until a result was ready. Anthropic's example Python loop avoids the leftover call by changing when it stores things. It adds a response to `messages` only once each of that response's calls has a result, so an error during a hold can't leave a call unanswered. A held wait call isn't in `messages` when this loop stops, so it needs no answer. The cleanup still ends the running migration call with a `failed` result.